School-bus routing software at a district office queues everything bound for its agent in one list: planner messages, approvals, tool outputs and stop requests. A developer wants to flush that queue into the call that creates the run, and needs to know what to filter out. Session creation in Claude Managed Agents (beta) takes an `initial_events` array, which seeds the new session, and only two types are allowed in it: `user.message` and `user.define_outcome`.

Everything else is refused. `user.tool_confirmation`, `user.tool_result` and `user.custom_tool_result` respond to an agent turn, and a session that is just being created has no turn yet. `user.interrupt` has no turn to stop. `system.message` is not accepted there either. Since a single invalid event rejects the whole create request, the filter has to run before the call.